**Q: My understanding is that `NOTHING FOUND` in an alts brief means the platform was actually searched and came up empty, not that data is on its way. Correct?**

Correct. In the alts-brief skill from Anthropic's Claude for Financial Advisors plugin, a `NOTHING FOUND` return from a platform read means the platform was reached, was searched, and holds nothing for this household. Claude is told to write it as an empty result together with the search the read reports. It is never shown as a "— pending" row, because that would say the data is still to come. It is also never turned into a question about candidates, because that would say the read found someone else.